A technical writer keeps getting uneven results from the instructions he gives Claude and would like to learn the main methods one step at a time. His team also does much of its work on AWS, so he wonders whether the lessons exist in a form hosted there. The "Prompt engineering interactive tutorial" fits both needs. It is the second course in Anthropic's anthropics/courses repository on GitHub, and the README describes it as "a comprehensive step-by-step guide to key prompting techniques." An AWS Workshop version is also available at this address:

```
https://catalog.us-east-1.prod.workshops.aws/workshops/0644c9e9-5b82-45f2-8835-3b5aa30b1848/en-US
```

He can take the tutorial from the repository or follow that link to the AWS Workshop version. In Anthropic's suggested order, it comes after Anthropic API fundamentals and before Real world prompting.